"Those little gains compound. They build speed, energy, and trust." One gain of that kind is a follow-up proposed for later the same day where it once would have waited until the following week. The words are those of Wade Foster, CEO of Zapier, and Anthropic's case study quotes them when explaining how Zapier's AI-first cultural shift let its teams pick up pace.